**Q: Can our bootstrap server push the Bedrock profile and credential helper to Claude Desktop, or do those have to be set on each device?**

The server can deliver them. Claude Desktop v1.25927.0 (2026-08-04) allowed a bootstrap server to deliver these keys:

- `disableDeepLinkRegistration`
- `microsoftAuthBroker`
- `userContentRendererUrl`
- `inferenceFoundryTenantId` and `inferenceFoundryClientId`
- `inferenceCredentialHelper`, along with its TTL, timeout, and silent-refresh keys
- `inferenceBedrockProfile`, `inferenceBedrockAwsDir`, and `inferenceBedrockAwsCliPath`
- `inferenceVertexCredentialsFile`

One condition came with the change: keys that name a local executable go through the `trustBootstrapLocalExec` consent prompt. That key was renamed `trustBootstrapDelivery` in v1.26832.0 (2026-08-06), with the previous name still accepted.